Searching for "tag" while planning work for a podcast network on Claude Enterprise, a developer found two similar names and nearly picked the wrong one. The backlog held three items: change how Claude is set up in the producers' Slack, cap what each editor can spend, and report cost per show.

Each item belongs to a different tool:

- **Claude's settings in Slack** are changed with the Claude Tag API. Despite the name, those settings have no relation to project tags.
- **A spend limit on each member** is set with the Spend Limits API, not with project tags.
- **Cost per show** is the job for project tags, the beta Claude Enterprise feature that labels claude.ai projects, for example `cost_code` set to `CC-4410`, so that reports group usage and cost by that label.

Only the third item uses the project tag endpoints of the Admin API.